**When ESC won't stop Claude Code in a JetBrains terminal**

Pressing ESC should interrupt a Claude Code operation, but in a JetBrains IDE's terminal it may fail to do so. The remedy lies in the IDE's terminal settings, reached through **Settings → Tools → Terminal**. There, pick one of two options: remove the "Switch focus to Editor" shortcut after clicking "Configure terminal keybindings", or clear the checkbox labeled "Move focus to the editor with Escape". Finish by applying the changes.